# Reading spend limits and increase requests in the Claude Enterprise Admin API

The Claude Enterprise Admin API is a public beta for organizations on Enterprise plans with usage credits enabled. It uses ID prefixes to tell its two resources apart. A SpendLimit, a configured limit at one scope level, has an ID beginning `spl_`. A SpendLimitIncreaseRequest, a member's ask for a higher limit, has an ID beginning `slir_`. All three reads described here need the `read:spend_limits` scope.

`GET /v1/organizations/spend_limits/{spend_limit_id}` fetches one SpendLimit. The ID usually comes from one of two places: the response to a POST that wrote a limit, or the `spend_limit_id` field of a SpendSummary, the computed row that reports a member's effective limit and period-to-date spend. An ID that isn't found in the organization yields 404.

```bash
curl "https://api.anthropic.com/v1/organizations/spend_limits/spl_01AbCdEfGhIjKlMnOpQrSt" \
  -H "x-api-key: $ANTHROPIC_ADMIN_KEY"
```

Increase requests can be read as a list or singly. `GET /v1/organizations/spend_limit_increase_requests` returns a `data` array sorted by `created_at` descending, plus a `next_page` cursor that becomes null on the last page. `GET /v1/organizations/spend_limit_increase_requests/{spend_limit_increase_request_id}` returns one request.

Membership governs visibility in both request reads. Once a requester has left the organization, the list excludes their requests and the single lookup answers 404, the same status it gives for a request that isn't found in the organization.

Two organization-level conditions apply to all of these endpoints. An organization that isn't on an Enterprise plan receives 400 "this endpoint is not supported for this organization type". One without usage credit billing receives 400 "overage billing is not enabled for this organization".